**Getting `unexpected tool_use_id` on a message thread. I send the user's new comment, then the finished async tool's result. Is the order a problem?**

Yes, the order can cause that error. On a Claude Messages API message thread, running results (the call is still working) and late results (sent afterward for an earlier async call) travel on a continue request, which is any request after the one that created the thread. You send them like any other new message.

Late results have a placement rule: they go in the first message of the request, ahead of any text in that message. Placed anywhere else in `messages`, a late result can trigger either the `unexpected tool_use_id` error or a 404 error. Move the result to the front and put the user's comment after it.